`delivery_health.traces` is an object on a Claude API telemetry destination (beta) that holds the most recent results of delivering spans to the OpenTelemetry collector. It has three fields: `last_error`, `last_error_at` and `last_success_at`. A response from `POST /v1/organizations/telemetry_destinations` shows the shape, here with placeholder values:

```json
"delivery_health": {
  "traces": {
    "last_error": "last_error",
    "last_error_at": "2019-12-27T18:11:19.117Z",
    "last_success_at": "2019-12-27T18:11:19.117Z"
  }
}
```